# Worked Example: Filling In a Zoom Chatbot's URLs and Collecting Its Keys

Suppose a developer has created a Zoom General App (OAuth) and wants a chatbot that responds to `/mybot`. The walkthrough uses the example values from the Team Chat Environment Setup guide in the Zoom plugin for Claude, found in Anthropic's knowledge-work-plugins repository.

**OAuth fields.** On the Basic Info page the developer enters the OAuth Redirect URL, a required field that holds the app's OAuth callback endpoint. During local development it follows this pattern:

```
http://YOUR_DEV_HOST:4000/auth/callback
```

In production it follows this one:

```
https://yourdomain.com/auth/callback
```

The OAuth Allow Lists are required as well, and they must include every URL that Zoom should treat as a valid OAuth redirect. Entries may be complete URLs or base URLs.

**Subscription fields.** The developer then enables Team Chat Subscription, without which the bot would not appear in Team Chat.

| Field | Meaning | Value entered |
|---|---|---|
| Slash Command | Command that invokes the bot | `/mybot` |
| Bot Endpoint URL | Webhook endpoint | `https://yourdomain.com/webhook` |

**Webhook secret.** To verify webhook signatures, the Chatbot API uses a Secret Token. The developer finds it at Features → Team Chat Subscriptions → Secret Token.

**App credentials.** Three more values sit together under App Credentials → Development: the Client ID, the Client Secret and the Account ID. Seeing the Client Secret takes one extra action, a click on "View". The chatbot's fifth credential, the Bot JID, is listed separately at Features → Chatbot → Bot Credentials.